**Anatomy of a role session in an EFS customer-held S3 bucket**

When Anthropic stores retained data for Enterprise Frontier Safeguards (EFS) in a customer's Amazon S3 bucket, it does so by assuming an IAM role in the customer's AWS account. In the Terraform setup, a single resource produces the five retained-data roles (`ingest`, `read`, `maintenance`, `media-erasure` and `verify`), and it waits for the bucket policy to exist:

```hcl
resource "aws_iam_role" "anthropic" {
  for_each   = local.roles
  depends_on = [aws_s3_bucket_policy.retention]

  name = "anthropic-efs-${local.role_digest}-${each.key}"
  # description and assume_role_policy omitted
}
```

The `role_digest` is 20 characters derived from the organization id, any user profile ID and the bucket name.

Suppose a session starts on `ingest`. The trust statement `AnthropicRolesAssumeWithExternalIdAndPurpose` allows `sts:AssumeRole` only if four conditions hold together:

1. `aws:PrincipalOrgID` is Anthropic's AWS organization.
2. `aws:PrincipalArn` matches `anthropic-storage-broker-*` in Anthropic's AWS account.
3. `sts:ExternalId` equals the bucket's external ID.
4. `sts:SourceIdentity` is one listed for the role, here `anthropic-efs-ingest`.

A companion statement, `AnthropicRolesNameTheirPurpose`, permits `sts:SetSourceIdentity` with the same tests except the third.

Once assumed, `ingest` can put objects, abort multipart uploads and list their parts under `slab/`, `media/`, `safeguards-data/slab/` and `safeguards-data/media/`. It cannot get or delete anything in S3, and `slab-manifest/` is outside its reach. It holds `kms:GenerateDataKey` and `kms:Decrypt` on the key that Terraform created, usable only through S3 because of a `kms:ViaService` condition.

A `read` session mirrors this. It gets objects and versions under those four prefixes plus `slab-manifest/` and `safeguards-data/slab-manifest/`, lists them under an `s3:prefix` condition, and has `kms:Decrypt` alone. The `maintenance` role holds the same two KMS actions as `ingest`.

The copy of the file that Anthropic publishes is for review only. A customer runs the one that the Claude Console provides.